The Claude Cookbook notebook "Latency Optimization on the Claude API" names three situations in which low latency matters. The first is a real-time product experience, such as a voice agent in a call center. The second is a time-sensitive dependency, such as a fraud check that has to clear before payment authorization times out. The third is a result whose value decays the longer it takes, such as an earnings call summary that traders need before the market reacts.